A primary school teacher wants to turn a Greek myth into a video for her class. She pictures several scenes in sequence with a voice telling the story, and she doesn't want to appear on camera.

The Krea plugin in the Claude marketplace includes a skill for this called `faceless-video`. According to its description, it creates finished, multi-scene, narrator-led faceless videos. The kinds it names are explainers, documentaries, educational stories, myth or fairy-tale retellings, kids stories, and narrated picture stories. Her project matches at least three of these, since it retells a myth, teaches, and is aimed at children.

One limit applies. The description says not to use `faceless-video` for a single clip. If she only wanted one brief shot of a ship at sea, this would be the wrong skill.